**Q: Which CorralData tools deal with SQL?**

Four of the tools in the CorralData connector for Claude concern SQL and queries:

```
execute_sql
get_query_context
lint_sql
validate_widget_query
```

These match the Claude marketplace listing's statement that the connector lets Claude "run and validate SQL" on the CorralData analytics platform. Going by their names, `execute_sql` covers the running side, while `lint_sql` and `validate_widget_query` cover checking, and `get_query_context` concerns context for a query. The connector also ships separate tools for exploring tables and schemas and for working with boards, board filters and widgets.